Per-customer trust setup for Claude Managed Agents workload authorization grants (agent JWTs, in beta by request) happens once and has four steps:

1. Tell the customer which scopes to request, and assign each account an `aud_tenant` identifier if customers can have several accounts.
2. Get the customer's issuer URL through a channel that confirms their identity, and check that it starts with `https://identity.anthropic.com/issuers/`.
3. Store the full URL with the customer's account or accounts.
4. Give the customer a way to decide what their agents may do.